Route managers at a vending-machine operator wait through five model turns whenever they ask which sales region brings in the most, because the assistant requests one region's revenue, reads it, and then requests the next.

Programmatic tool calling fits any task that calls one tool for each of N items. With its batch-processing-with-loops pattern, Claude writes a single script that iterates over the regions and calls the revenue tool each time inside a code execution container. Model round trips drop from N, one per region, to 1.

To enable it on the Claude API, the developer lists the code execution tool (version `code_execution_20260120` or later) in `tools` and adds `"allowed_callers": ["code_execution_20260120"]` to the revenue tool, using a supported model such as `claude-opus-5-6`. The app still supplies a `tool_result` whenever the script pauses for data.